**Making artifacts visible in an eval hill-climbing report**

Hill-climbing on an eval means improving a Claude-powered app against a fixed test: run it, read the failures, change something, and run again. In the Claude API hill-climbing workflow (`/claude-api hillclimb`), many apps under test take in or emit material that is not plain chat text. Input images and PDFs, computer-use screenshots, generated HTML, SVG or plots, and files written by the model all count. A person reviewing a case should be able to look at these things themselves, because a filename says nothing about whether the output was right.

The full report viewer displays artifacts in its Transcripts tab. Its slots are prebuilt, so the eval runner's only job is to fill them. There are three routes.

The first carries inputs. An `attachments` list on the case's row in `results.jsonl`, the per-case results file, renders above the first user turn:

```json
"attachments": [{"kind":"pdf","ref":"baseline/inputs/case_3.pdf","alt":"source doc"}]
```

The second carries outputs. A trace is the saved conversation for one case and one repetition, stored as a list of turns. An output artifact is attached to the turn that produced it and renders below that turn:

```json
{"role":"assistant","content":"...","attachments":[{"kind":"html","ref":"v2/out/case_3.html"}]}
```

The third needs no work from the runner. When an assistant turn's `content` holds a fenced ` ```html `, ` ```svg ` or ` ```json ` block, the full viewer adds a "> Render" toggle to it automatically.